**The markdown body of a `.local.md` settings file**

The markdown body is the part of a Claude Code plugin's `.claude/plugin-name.local.md` file that comes after the YAML frontmatter. Anthropic's `plugin-settings` skill, from the plugin-dev toolkit, lists four kinds of content that it can hold: task descriptions, additional instructions, prompts to feed back to Claude, and documentation or notes. The skill's basic template places this list under the heading "Additional Context".